**Choosing a Sample Repository for the Zoom Video SDK for Linux**

Developers starting on the Zoom Video SDK for Linux can pick from three sample repositories listed by the `video-sdk/linux` skill, part of the partner-built Zoom plugin in `anthropics/knowledge-work-plugins`. The skill's documentation is based on Zoom Video SDK for Linux v2.x.

| Goal | Repository | Description |
|---|---|---|
| Work with raw data | `zoom/videosdk-linux-raw-recording-sample` | Official raw data sample |
| Build a Qt interface | `tanchunsiong/videosdk-linux-qt-quickstart` | Qt6 UI integration |
| Build a GTK interface | `tanchunsiong/videosdk-linux-gtk-quickstart` | GTK3 UI integration |

Choose the raw recording sample when the project centres on capturing raw audio and video. Raw data here means the YUV420 video and PCM audio that the SDK makes available to application code. Choose one of the two quickstarts when the project needs a user interface, and match it to the toolkit: the first quickstart covers Qt6, and the second covers GTK3.

Whichever starting point is chosen, the skill's memory rule applies to raw data handling. It says to always use heap memory mode, which is selected through the initialization parameters for video, share and audio data:

```cpp
init_params.videoRawDataMemoryMode = ZoomVideoSDKRawDataMemoryModeHeap;
init_params.shareRawDataMemoryMode = ZoomVideoSDKRawDataMemoryModeHeap;
init_params.audioRawDataMemoryMode = ZoomVideoSDKRawDataMemoryModeHeap;
```

All three fields take the same value, `ZoomVideoSDKRawDataMemoryModeHeap`.